**Q: If I hook Claude Code up to iMessage, which of my texts actually flow into it?**

Every text to the Mac reaches the plugin's access gate, but the assistant sees only the conversations that access control selects. The iMessage channel plugin for Claude Code, in the anthropics/claude-plugins-official repository, reads the Mac's Messages database directly at `~/Library/Messages/chat.db`. Because it works from that database, a text from any contact, in any chat, arrives at the gate. The gate is the filtering step in front of the assistant, and the plugin's access control settings decide which of those conversations get through to it.